**Q: Claude said my Excel dashboard has color coding and formulas, but all I see in the chat is a plain table. Did it mess up?**

Not necessarily. The chat preview of an Excel file that Claude creates shows only the basic table structure. The actual spreadsheet contains working formulas, formatting, color-coded cells and typography, and these may not appear in chat. Download the file and open it to see the full sheet with its formatting intact. Do that before you request changes from Claude, so that your feedback reflects the real file and not the simplified preview.